**`marketplace_updated` on the Compliance API Activity Feed: what sets it off?**

Two things do, for Claude Enterprise plugin marketplaces. One is a change to the marketplace's default installation setting, the value that controls who can use plugins that inherit it. The other is an administrator or owner starting a synchronization in claude.ai. The event name alone therefore doesn't prove that access changed.

When the default does change, the feed records exactly one `marketplace_updated` event. It adds no per-plugin events, even though the organization-wide value changes for every plugin inheriting that default. If you keep per-plugin access data, refresh it through the Plugins API after this event, for example with `GET /v1/organizations/plugins/{plugin_id}/installation_settings`.